**Q: Presumably the main scaffold in Anthropic's ELA differentiation skill is chosen by grade, with story maps for little kids and so on?**

No. The ELA reference of the `k12-lesson-differentiation` skill tells Claude to select the primary scaffold (the main support for below-level students) by literacy task, not by grade level. A table pairs each task with a scaffold, so argumentative writing gets a claim–reason–evidence frame. The primary scaffold is picked before the scaffold density cap is applied; that cap limits embedded scaffolds to 1–2 per task. If a lesson spans multiple task types, Claude is told to pick the scaffold for the task where below-level students most need support.